**Recovering a title that was never saved**

A climbing gym's staff wiki links to text documents in a Claude project by ID alone. One link now returns 404 from the Compliance API, and the developer wants to display the document's title and origin in its place.

The first step is `GET /v1/compliance/apps/projects/{project_id}/attachments`, which lists the project's current attachments. A text project document (`claude_proj_doc_...`) that is absent from the list was deleted.

When metadata is all that is needed, the `claude_project_document_uploaded` activity record supplies part of it: who uploaded the document, when, and to which project. The record does not include the document's name. The wiki can therefore show an uploader, a date and a project for the dead link, but a title has to come from the gym's own data, stored while the document still existed.